**Reusing a subscription login in a home-made tool**

A bioinformatician once noticed that Anthropic's desktop research app held a login credential tied to her Max plan. She sketched a script of her own that would borrow such a credential to send requests overnight, and she still has the idea in her notes.

That credential was an OAuth token, the means by which the Claude Science desktop app authenticated with Anthropic's servers. The legal terms stated for the app, which has now closed, restrict it. OAuth authentication is intended exclusively for purchasers of Claude Pro, Max, Team and Enterprise subscription plans, and it is designed to support ordinary use of Claude Science and other native Anthropic applications. Her script is not a native Anthropic application.

Anthropic reserves the right to take measures to enforce these restrictions and may do so without prior notice. She can ask about permitted authentication methods at anthropic.com/contact-sales.